To choose a model for a soil-report interpreter, an agronomy startup sends identical requests to four Claude models, changing only the model name, and labels the results a fair test. One variable slipped through: the models don't all start from the same effort setting.

The effort parameter steers how much a model thinks under adaptive thinking, and its default on the Claude API varies. Claude Fable 5.2 defaults to `high`, alone in the current lineup. Claude Opus 5.6, Claude Sonnet 5.6 and Claude Haiku 5.5 default to `medium`, as does the legacy Claude Opus 5.5.

The startup can set effort explicitly to the same value in all four runs, or record each default beside its scores. If other models join the test, those with no default effort value don't support the parameter.